Each middleware registered with the Anthropic SDK has access to both directions of an exchange with the Claude API. On the way out, it can inspect the request or replace it with a different one. On the way back, it can inspect the response or replace that too. Middleware is therefore able to modify traffic as well as observe it.